**npm's `claude.cmd` and the Python Agent SDK**

On Windows, an npm install of Claude Code creates a shim named `claude.cmd`, which is a batch script. The Python Claude Agent SDK, in `claude-agent-sdk` 0.2.124 and later, will not launch that file as its CLI, and it treats any other `.cmd` or `.bat` path the same way. When the CLI path it uses turns out to be such a script, the connection fails with a `CLIConnectionError` whose text starts `Refusing to execute batch script`.